**Q: Is it fair to say an agentic workflow is fixed in advance, while an individual agent behaves dynamically?**

A: That matches the distinction in Anthropic's "Building Effective AI Agents" guide. Its chapter on common architecture patterns says that workflows are predefined and static, unlike the dynamic behavior of individual agents. The guide defines agentic workflows as the structure of how agents operate, which covers how they communicate, how they hand off tasks and how they collaborate toward shared objectives. It names sequential and hierarchical as the two common agent workflow patterns.